Priya manages a support operations team and keeps hearing that her engineers want to build an AI agent. She wants to understand how such an agent is put together by trying it herself, but she has never written a program and has been skipping every tutorial that opens with a blank editor.

The Agent SDK Workshop, in the anthropics/agent-sdk-workshop repository, suits her. It is a set of hands-on materials for building production agents with the Claude Agent SDK for Python, and it requires no code writing. Participants do three kinds of things: they flip switches, they pick components from lists, and they write prompts. The SDK does the rest. Priya still needs Python 3.10 or later and an Anthropic API key, and after setup she can start the first exercise with `./workshop demo`.